**`tools.custom.description` and `tools.custom.input_schema`**

Both attributes are optional strings on a custom tool in `anthropic_beta_bedrock_agent`, the Anthropic Terraform provider's resource for a Managed Agents agent on Amazon Bedrock. `description` says what the tool does, and it is shown to the agent to help it decide when to use the tool. `input_schema` holds the JSON Schema that defines the tool's expected input parameters.

```terraform
tools = [{
  custom = {
    name         = "lookup_order"
    description  = "Looks up an order by its number."
    input_schema = "{\"type\": \"object\"}"
  }
}]
```